A DevOps engineer at an online retailer maintains a build with many particular dependencies. She doubts that an automated helper could reproduce that setup, or know why a given run failed.

Chunk, CircleCI's agent built with Claude, relies on something she would already have written as a CircleCI customer. Customers describe their build environment in their CI configuration, so Chunk can spin up those environments as sandboxes in which Claude has access to the right dependencies and tools. The context that Claude gets depends on the kind of problem. For build failures, Claude receives logs as context. For tests, it gets results from previous runs. With that environment and context, Claude generates a fix, which CircleCI pipelines then validate.